**Which cloud platforms bind the fallback credit token to the caller?**

*Doing an architecture review; our calls are spread over several identities.*

Three of them: Amazon Bedrock, Amazon Bedrock (bedrock-runtime), and Claude Models on Google Cloud (Google managed). These platforms have no workspaces, so the token that a refusal returns is bound to your caller identity. For your design, that means the retry on the fallback model should be sent by the same caller identity that received the refusal.

Fallback credit is in beta on all three and works through the Messages API, with the `fallback-credit-2026-07-01` beta sent on the first request and on the retry. Mind the naming on Google Cloud: this binding is stated for the Google managed offering, which is listed separately from the Anthropic managed one.